Two scheduled scripts run at a beekeeping-advice app whose customers, honey cooperatives, pay for their own Claude requests. One confirms who is still connected, and the other totals usage. The developer hoped a single environment variable could serve both.

Linked billing in Claude Platform OAuth, which lets an app bill requests to a customer's Claude organization, splits these jobs across two credentials. The status check (`GET /v1/user_profiles/{id}`) and the unlink endpoint (`POST /v1/user_profiles/{id}/unlink`) take the app's operator service account. Its access token comes from Workload Identity Federation, through a federation rule granting `workspace:developer`, the default scope. The usage script calls the Usage and Cost Analytics API with an Admin API credential: an Admin API key, or an OAuth access token with `org:admin`.

Claude Platform OAuth is a Beta Service, so endpoints, parameters, and behavior can change.